**Q: I'm about to run the cold-start interview for the ip-legal plugin. What will it ask me about escalating bad findings?**

Escalation is Part 5 of the `cold-start-interview` skill in the ip-legal plugin, part of Anthropic's claude-for-legal GitHub repository, and it is budgeted at 1-2 minutes. The skill tells Claude to ask two questions, who gets the memo and who decides, for each of three finding types:

- **Clearance conflict:** a meaningful hit on a proposed trademark.
- **FTO blocker:** a freedom-to-operate review surfaces a patent that the product plausibly reads on.
- **OSS copyleft:** an open-source review finds a GPL-family dependency in a product the company distributes.

It helps to know beforehand who receives and who decides each of these on your team.